**Running Claude Code inside a GitHub workflow**

To run Claude Code as part of a GitHub Actions workflow, a developer can use the action found under `base-action` in Anthropic's anthropics/claude-code-action repository, known as the Claude Code base action. It suits custom workflows built on top of Claude Code. A workflow that processes untrusted input, such as issues, fork pull requests or external comments, should use `anthropics/claude-code-action` instead, because the base action leaves trust decisions to whoever calls it.